**Why would a company need an Explore page in Claude when people can already share things with each other?**

Anthropic's reasoning, given when it announced Explore on December 9, 2026, is that direct sharing doesn't travel far. When someone at work makes something with Claude, it tends to stay with that person and whoever they shared it with directly. A person on another team may then end up making the same thing. The company Explore page, available on Team and Enterprise plans, lists shared artifacts, which are things like dashboards made by describing them to Claude. Someone can look there first and build on the original.